**How many tenant-level API keys can be active in Claude for Government**

Fifty active keys is the ceiling for keys that tenant administrators create for their Claude for Government tenant, including keys that pull Compliance API events from every organization. What a key is allowed to read makes no difference to the count. Keys made in an organization admin portal fall under that organization's limit instead, because the 50-key limit belongs to the tenant admin portal alone.